`write:claude_tag` is the scope that permits changes to a Claude Tag Bundle's domain entries, the rules that allow or block Claude's requests to named hosts. Its counterpart, `read:claude_tag`, permits reading them. The scopes must be on the Enterprise Admin API key stored in `ANTHROPIC_API_KEY`, and they come on top of the general Claude Tag API prerequisites. That API is in beta, and only Claude Enterprise organizations have access to it.